Before adding anything to her setup, a freelance web developer likes to know what comes in the box. She is about to take on a client project built on Base44 and wants a list of what the Base44 plugin for Claude actually contains.

The plugin includes five skills, each named on its Claude marketplace page. The skill base44-cli covers the base44 command-line tool for configuring resources and initializing projects. The skill base44-remote-dev connects a coding agent such as Claude Code to the Base44 sandbox. The skill base44-sandbox handles developing inside Base44's cloud sandbox without a local checkout. The skill base44-sdk covers the library that communicates with base44 services. The skill base44-troubleshooter investigates production issues through backend function logs and workflow run history. With those five names she can match each part of her client's project to a skill.